The policy-monitor skill in the privacy-legal plugin (anthropics/claude-for-legal) says that in-product consent flows should match the privacy policy. These flows are the screens where users make data-use choices: onboarding consents, settings toggles and "we've updated our policy" dialogs. Its reasoning is that the policy says what the company does, while the consent flow says what the user agreed to. The skill adds that sector-specific notices, including GLBA privacy notices, HIPAA Notices of Privacy Practices (NPPs), FERPA directory notices and COPPA direct notices, have their own update obligations and their own consistency requirements with the general policy.